**Finding your own usage**

A grant writer at a research institute has been leaning on Claude to draft proposals and assemble budget spreadsheets. Wanting a sense of how much she has used, she keeps a tally in a notebook and is about to email IT for the real figure.

Her institute is on an Enterprise plan and has given her the new unified Claude experience, in which one conversation starts as a chat and continues in a cloud sandbox when a task needs code or files. Members with usage-based seats see their own usage of this experience on their usage page, and she holds such a seat.

The entry to look for is Chat and Cowork unified. Her chats, cloud sessions, and use of the Cowork desktop app count toward that line while she has access.